**Q: My dotfiles export an API key and a base URL for the Claude API. For one `ant` call I want a saved profile to be used without unsetting anything. How?**

Pass the flag `--profile <name>` on `ant` 2.17.0 or later. From that version of the Anthropic CLI, the flag makes the request ignore `ANTHROPIC_API_KEY`, `ANTHROPIC_AUTH_TOKEN` and `ANTHROPIC_BASE_URL`. The environment variable `ANTHROPIC_PROFILE` won't do the job, since those three variables still win over it. Two cautions apply. `ant beta:worker` ignores `--profile`, so the flag can't shield that command from your exports. The request also fails if the named profile doesn't exist or isn't logged in, unless `--api-key-stdin` or `--auth-token-stdin` passes a credential.